A documentation site generator has Claude write pages through a `write_file` tool with `path` and `contents` arguments that stream live. One page was published with only half its text. The developer's schema check had passed, since both fields were present and both were strings.

This is the truncation case of `eager_input_streaming` on the Claude API, the setting that sends tool input unbuffered. Any `stop_reason` other than `tool_use` can cut a `tool_use` block off mid-input, for example when the response hits `max_tokens`. A truncated input usually parses as a valid partial object, so parsing raises no alarm. The `stop_reason` check is what catches it.

The rule is to run tools only when `stop_reason == "tool_use"`. The generator should read the final message, test its stop reason, and only then validate the input against the schema and write the file. On `max_tokens` it retries with a higher `max_tokens`.